The Files API on Claude Platform separates storing a file from using it. A developer uploads the file one time and receives an ID. Any later Messages API request names that ID as `file_id` in a content block, so the file does not have to be uploaded again for each call. The feature is out of beta, and TypeScript code reaches it through `client.files` in SDK 0.119.0 or later. It is not offered on Amazon Bedrock or Google Vertex AI.

```typescript
{ type: "document", source: { type: "file", file_id: uploaded.id } }
```

Here `uploaded` is the object returned by `client.files.upload`.